"Logout", followed by a fresh sign-in, is what an admin asks Claude for Microsoft 365 members to do after changing the connection in the Enterprise Admin Console. Members should know beforehand that logging out deletes their saved Outlook conversations and writing style. One exception avoids that step: a new gateway address or header takes effect without a logout, as long as the member's existing token still works.